**Archive environment**

**Archive environment** is the control for retiring a Claude Code cloud environment you created: open the environment for editing, select it, and confirm. A shared environment, one available to a whole Team or Enterprise organization, is archived by an Owner from the **Cloud environments** page in admin settings. Sessions already running in the environment continue afterward, but archiving can end their access to its network secrets, the API keys or tokens stored on it.